**The sample URL policy, step by step**

The example URL test for the beta SDK browser toolset passes `about:blank`, adds `https://` if no case-insensitive scheme prefix is present, and swaps `\` for `/` because browsers read a backslash as a slash in web URLs. It parses with `urlsplit` (`URL.parse` in TypeScript) and accepts `http` or `https` on a listed host or its subdomain. It isn't production grade.

```python
import re
from urllib.parse import urlsplit

ALLOWED_HOSTS = ("example.com", "iana.org")
SCHEME_PREFIX = re.compile(r"[a-z][a-z0-9+.-]*:", re.IGNORECASE)

def is_allowed(url: str) -> bool:
    if url.lower() == "about:blank":
        return True
    with_scheme = url if SCHEME_PREFIX.match(url) else f"https://{url}"
    try:
        parts = urlsplit(with_scheme.replace("\\", "/"))
    except ValueError:
        return False
    host = parts.hostname or ""
    listed = any(host == name or host.endswith(f".{name}") for name in ALLOWED_HOSTS)
    return parts.scheme in ("http", "https") and listed
```